Connect first, send second: that is the required order for a Claude Managed Agents (beta) session driven from C#. A session's event stream delivers only later events, so whatever happens before the connection is made never arrives on it. The plain streaming call doesn't guarantee this order, because it waits for the first read before connecting. The form to use is `WithRawResponse.StreamStreaming`.

```csharp
using var stream = await client.Beta.Sessions.Events.WithRawResponse.StreamStreaming(session.ID);
await client.Beta.Sessions.Events.Send(session.ID, new()
{
    Events =
    [
        new BetaManagedAgentsUserMessageEventParams
        {
            Content = [new BetaManagedAgentsTextBlock { Text = "List the files here" }],
        },
    ],
});
```